**Q: Quick sanity check: adding, updating and deleting a Zoom Phone user's shared access setting all use a resource called `shared_setting`?**

Yes. The granular OAuth scopes reference in the Zoom plugin, part of Anthropic's `knowledge-work-plugins` repository, maps the three endpoints this way:

- Add a user's shared access setting: `phone:write:shared_setting`
- Update a user's shared access setting: `phone:update:shared_setting`
- Delete a user's shared access setting: `phone:delete:shared_setting`

Only the action in the middle changes, from `write` to `update` to `delete`. Each scope is listed in three forms: unsuffixed as shown above, with `:admin`, and with `:master`. Deleting a shared access setting, for example, lists `phone:delete:shared_setting`, `phone:delete:shared_setting:admin` and `phone:delete:shared_setting:master`.